To keep product names surprising, a candle maker's copywriting agent on Claude Opus 4.6 turns up the randomness of its output. It also rations reasoning by token count, and switches reasoning off for short labels. None of that carries over to Claude Opus 5.6, where thinking is always on and both thinking budgets and sampling parameters are rejected.

From Claude Opus 4.6, change the request settings:

- Remove sampling parameters and the `disabled` thinking type.
- Replace thinking budgets with an effort level, set explicitly.
- Switch forced tool use to `auto`.

Then review the surrounding features:

- Move computer use to the toolset and update the agent loop.
- Check requests that ask for fast mode.
- Keep each batch request to 128,000 output tokens at most.
- With the advisor tool, use a supported advisor, and expect its advice to arrive encrypted.